**Q: The guide I got from `/legal-clinic:build-guide` has no AI-draft banner at the top. I figure that's intentional since it isn't student work. Correct?**

A: Correct. The build-guide skill in Anthropic's legal-clinic plugin (claude-for-legal repository) tells Claude not to prepend this label to its output:

```
[AI-ASSISTED DRAFT — requires student analysis and attorney review]
```

That label is for student outputs. Everything the build-guide skill produces is a supervisor-facing configuration artifact rather than student work product. The guide file's location reflects this: it is a supervisor configuration document that sits next to CLAUDE.md in the plugin config directory, not in a matter workspace.